Plain `http://` works for terminal login to a self-hosted Claude Managed Agents server with just three hosts: `localhost`, `127.0.0.1`, and `::1`. A server at any other host, such as `cma.example.com`, has to be addressed with `https://`. This requirement applies to the URL that a developer gives to `cma-server-admin login`. A developer who wants a listing of that command's other flags gets it with `-h`:

```bash
./cma-server-admin login -h
```